**Q: Defining a type for individual search hits in Claude's streamed web search output. Shape? Anything nullable?**

Each hit is an item in the `content` array of a `web_search_tool_result` block, the Messages API content block that carries search results. An item has `"type":"web_search_result"` plus four fields: `title`, `url`, `encrypted_content` and `page_age`. Allow `null` for `page_age`.

Here is one item from a `claude-opus-5-6` stream that used the `web_search_20250305` tool, with `encrypted_content` shortened:

```json
{
  "type": "web_search_result",
  "title": "Weather in New York City in May 2025 (New York) - detailed Weather Forecast for a month",
  "url": "https://world-weather.info/forecast/usa/new_york/may-2025/",
  "encrypted_content": "Ev0DCioIAxgCIiQ3NmU4ZmI4OC1k...",
  "page_age": null
}
```

The two type names are easy to confuse: `web_search_tool_result` is the outer block, and `web_search_result` is a single item inside it.